**When a developer's cost readout disagrees with the gateway**

Priyanka runs the internal gateway that her company's engineers sign in to from Claude Code. At the end of each month, someone forwards her the figure from their own terminal and asks why it differs from what the gateway says they spent.

Claude Code 2.1.268 (September 10, 2026) added a way to line these numbers up on the Claude apps gateway. With `pricing:` set in the gateway's `gateway.yaml`, signed-in Claude Code clients received the same rates through managed settings. As a result, the `/cost` command and telemetry matched the gateway's spend meter.

For Priyanka, the step is to set `pricing:` in `gateway.yaml`. The shared rates depend on that key being set, and they reach Claude Code clients that are signed in to the gateway. An engineer can check the installed version with `claude --version`.